When a Claude Managed Agents session needs the `main` branch of a GitHub project available at `/workspace/repo`, attach it as the session is created. The TypeScript example reads the token from the `GITHUB_TOKEN` environment variable and passes it with the URL, path and branch. Together these fields form one `resources` item whose `type` is `"github_repository"`, sent through the beta sessions API.

```typescript
const session = await client.beta.sessions.create({
  agent: { type: "agent", id: agent.id, version: agent.version },
  environment_id: environment.id,
  async_tools: { type: "enabled" },
  resources: [
    {
      type: "github_repository",
      url: "https://github.com/owner/repo",
      mount_path: "/workspace/repo",
      authorization_token: process.env.GITHUB_TOKEN,
      checkout: { type: "branch", name: "main" },
    },
  ],
});
```